**Q:** Our backend adds up the token counts from each Claude API response and writes them to a database. Finance doesn't trust the totals. Is there an official number to compare against?

**A:** Yes. Claude Console organizations can query the usage endpoint of the Usage and Cost API, `https://api.anthropic.com/v1/organizations/usage_report/messages`. It tracks token consumption for the entire organization and breaks it down in detail by model, workspace and service tier, so you are not relying solely on counts taken from responses.

The endpoint is part of the Admin API, and keys scoped to a single workspace don't work with it. It is also a legacy API: for a new integration, use the Usage and Cost Analytics API (in beta). Claude Enterprise organizations can't call the legacy endpoint at all.